3650 days and 90 days are the two validity periods to plan around after following Anthropic's openssl commands for an MCP tunnel without programmatic access (research preview on Claude Platform). The short period belongs to the CA-signed server certificate, whose common name is the tunnel domain (`/CN=${TUNNEL_DOMAIN}`). The long period belongs to the self-signed CA that signs it, named `/CN=mcp-tunnel-ca`. Key type and size are the same for both: RSA 2048, requested with `-newkey rsa:2048`.